**Why a long chat keeps getting slower to answer**

Priya builds a tutoring app where students work through chemistry problems with Claude over many messages. She assumed each call carried only the student's latest question. In fact, with Anthropic's Messages API, every new request sends the entire conversation again: each message from the user and each reply from Claude so far. One user message together with Claude's reply to it is a turn, and after ten turns most of a request is text that Claude already read earlier.

Prompt caching fits this case. With it, Claude doesn't have to read that earlier text again from the start, so each turn is faster and cheaper. Priya adds one setting, `cache_control`, to her request, and the `usage` field in each response shows her whether caching worked.